The spec for a board-game publisher's rulebook-formatting agent has one line about tool approvals: "automatic, as the baseline for the standard tools." The Go developer needs to know where that baseline is written.

In Claude Managed Agents (`client.Beta` in the Go SDK), it is the default permission policy of the agent toolset, the `OfAgentToolset20260401` entry in the agent's `Tools`. Choosing the auto policy takes three nested values: `DefaultConfig`, its `PermissionPolicy`, and the `OfAuto` variant.

```go
OfAgentToolset20260401: &anthropic.BetaManagedAgentsAgentToolset20260401Params{
    DefaultConfig: anthropic.BetaManagedAgentsAgentToolsetDefaultConfigParams{
        PermissionPolicy: anthropic.BetaManagedAgentsAgentToolsetDefaultConfigParamsPermissionPolicyUnion{
            OfAuto: &anthropic.BetaManagedAgentsAutoPolicyParam{},
        },
    },
},
```

`DefaultConfig` and `PermissionPolicy` are plain struct values, while `OfAuto` takes a pointer to an empty `anthropic.BetaManagedAgentsAutoPolicyParam`. That last type name ends in the singular `Param`. The whole entry is passed to `client.Beta.Agents.New` when the agent is created.